"If it turns out to be off, I'll flip it tomorrow and today's conversations will show up then," says a developer configuring an internal menu-costing tool for a catering company.

That assumption is unsafe with Enterprise Frontier Safeguards (EFS, in beta) on Claude Platform on AWS. Transcripts, which Anthropic sends to your bucket for your team to read, might be missing for any request sent while the Compliance API is off. Turning the Compliance API on later might not produce them. Verify that it's on before the first request, and keep it on.

To check during setup, open a second tab at `platform.claude.com/data-controls/compliance` in the Claude Console and find the **Compliance API** toggle. Use a separate tab because EFS setup has you stay on the Data retention page until the single save at the end.